**Customer stories tend to be all praise. Does etoro admit Claude gets anything wrong?**

It does. In Anthropic's case study on etoro, whose team selected Claude Opus 4.6 and Claude Opus 4.8 through Claude Code to write most of its new mobile app, CEO Yoni Assia acknowledged that Claude is "sometimes confidently wrong about our own conventions." The mistake he names is specific: it concerns etoro's own ways of doing things, and it is delivered with confidence. According to the case study, three safeguards catch those slips before they ship, namely tests, code review, and staged rollouts. The team is described as direct about what its review process catches.